**Decision guide: which platform supports data residency for your Claude model?**

Claude Platform's data residency feature lets you choose where inference runs through `inference_geo`, which takes `"us"` or `"global"`. Model support differs among three platforms, and the Claude Mythos family is where the differences appear.

*Start with the shared list.* The Claude API, Claude Platform on AWS and Claude Models on Google Cloud (Anthropic managed) all offer data residency through the Messages API for these models:

- Claude Fable 5.2, 5.1 and 5
- Claude Opus 5.6, 5.5, 5, 4.8, 4.7 and 4.6
- Claude Sonnet 5.6, 5.5, 5 and 4.6
- Claude Haiku 5.5

*Do you need Claude Mythos 5.2, 5.1 or 5?* Choose the Claude API or Claude Models on Google Cloud (Anthropic managed). Claude Platform on AWS lists no Mythos model for data residency.

*Do you need Claude Mythos Preview?* Only the Claude API lists it. Neither of the other two platforms does.

*Are you building on Claude Managed Agents?* The Claude API and Claude Platform on AWS both list data residency for Managed Agents, each with the same model list that it has for the Messages API. On the Claude API, that means the shared list plus all four Mythos models; on AWS, it means the shared list alone. Claude Models on Google Cloud (Anthropic managed) lists data residency for the Messages API only.

A team that wants a Managed Agents agent on Claude Mythos 5.2 with a pinned geography is left with one listed platform, the Claude API.